**Q: What do the big consulting firms expect 2026 to look like for AI agents, according to Anthropic's report?**

In Anthropic's 2026 State of AI Agents report, Chapter 06, titled "Outlooks and perspectives", collected forecasts from leading services providers, including Accenture, Boston Consulting Group (BCG) and Deloitte. The chapter said these firms see 2026 as marking AI agents' transition from pilots to production systems. Each firm emphasized a different part of that move. Accenture focused on conversational interfaces, BCG on agents driving real business impact, and Deloitte on workforce transformation. The chapter also said that Anthropic's 2025 Economic Index shows the shift is already underway and reveals where agentic adoption succeeds and where it stalls.